**Our plugin marketplace syncs from Git. How do I ship a new version, and is there an endpoint to force the sync?**

Make the change in the repository. When a plugin lives in a marketplace synchronized from Git, you edit its files there, and the next synchronization stores them as a new version of the plugin.

The Plugins API has no way to trigger that synchronization, so your automation cannot force it through the API. If waiting is a problem, for instance because a content scan blocked the current version and you have committed a fix, ask someone who manages the marketplace. That person can start a synchronization in claude.ai.